The `anthropic-beta: webhooks-2026-10-07` header belongs on every organization webhooks request to the Claude API, where the feature is in beta. A request without it returns a `404`. The SDK and the CLI send the header for you, as in this Python SDK call:

```python
client = anthropic.Anthropic()

endpoints = client.beta.organization.webhooks.list()
```

A `404` is also the response when a request uses a kind of credential that these requests don't accept.